# Design note: an AI fluency program built from Claude Academy courses

**Goal.** Give staff in different roles a shared course plus one that matches their work, using Claude Academy.

**Shared core.** The "Become AI fluent" group supplies two candidates, each with 1 quiz and a completion badge. "AI Fluency: Framework and foundations" takes 4 hr for 14 lessons. "AI capabilities and limitations" takes 3.5 hr for 13 lessons. Assigning both costs each person 7.5 hr.

**Audience track.** "AI Fluency, for your world" holds nine audience-specific courses:

| Audience | Lessons | Quiz |
|---|---|---|
| Builders | 9 | 1 |
| Creative work | 8 | 1 |
| Educators | 4 | 1 |
| pK–12 educators | 10 | 1 |
| pK–12 Train the Trainer | 4 | none listed |
| Facilitators | 7 | 1 |
| Nonprofits | 9 | 1 |
| Small businesses | 8 | 1 |
| Students | 5 | 1 |

**Optional beta courses.** Two "Become AI fluent" courses are marked beta. "Building effective human-agent teams (beta)" is 5 lessons and 45 min, with 1 quiz and a completion badge. "AI Fluency for Scientists (beta)" is 40 lessons and 3 hr, and it is listed without a quiz or badge, so the program cannot count on a badge from it.

**Rollout owners.** If the organization is adopting Claude Enterprise, the people leading that effort have a course outside the fluency groups. "Deploying Claude Enterprise with confidence: The five decisions that shape your rollout" is under "Learn the products", with 14 lessons, 1 quiz, a 2.5 hr duration and a completion badge.